A long-running chat at a landscaping supplier keeps showing up as a session in late November, although the buyer only asks it short questions now. Weeks ago she uploaded a supplier file to it. The developer of the usage report expected the new counting to have ended this.

That chat may still be on the previous rule. Before the change that the Claude Enterprise Analytics API announced on November 20, 2026, a chat in Chat and Cowork unified counted as a session after it moved into a Cowork cloud session, a sandbox where Claude runs code. It kept counting on later days, and uploading some types of files could cause the move.

The new per-UTC-day rule reached chats gradually, and existing chats could change later than new ones. Until it arrived, each chat followed the previous rule.